**Q: Someone on my team revised a Safety Case response in our Enterprise Frontier Safeguards bucket. How long does the earlier version survive, and is it the same for Transcripts?**

The two file types follow different rules. With customer-owned storage on Amazon S3, a feature of Enterprise Frontier Safeguards (EFS, in beta) that keeps a workspace's safety data in your own bucket, the setup file's lifecycle rules set retention by file type.

Your team's responses count among the "other" Safety Case files. Those expire after 2,555 days (about 7 years), and each earlier version stays for 2,555 days from the point when it stops being current.

Transcripts and Safety Case summaries have a much shorter life. They expire after 28 days, and their earlier versions are deleted 3 days later.